The report of the clinical-note-extract skill, in Anthropic's anthropics/healthcare repository, has one row per (note, field):

```
note_id | field | value | presence/temporality/experiencer | span | check
```

A completion summary follows, counting fields requested, populated and null, and showing for each `check.kind` what passed versus what was flagged. It names any terminology `via` that lacked a connector. The skill tells Claude never to let a failed check or an unverified span pass silently.